**Q: New to this. Which subjects is my gateway supposed to let in for Claude Tag's federated agent access?**

You have two forms of the subject check. The stricter one accepts the full subjects of the agents you list, plus the **Control subject**, a reserved agent that the console's connection check uses. The minimum form accepts every subject that starts with your **Subject prefix**:

```
wimse://identity.anthropic.com/org/<your organization ID>/agent/
```

Match the prefix all the way through the `/agent/` part. If you keep a list, two omissions cause trouble. Leaving out the **Control subject** fails the connection check, and leaving out an agent makes the gateway reject that agent's requests.